**Is there anything for Claude that helps me keep on top of my Etsy orders? I'm drowning in them.**

Yes. Order Management for Etsy is a plugin listed in the Claude marketplace on claude.com, and it lets Etsy sellers manage their orders in chat. With it you can see what to ship first, make a packing list, check a buyer's personalization before you make the item, add tracking numbers, and answer "where is my order" questions. On the tracking step, the plugin's listing says that you, the seller, approve every tracking number before it is sent.